# Reference card: what each stop control reaches

Claude Managed Agents (beta on Claude Models on Google Cloud (Anthropic managed)) has several controls for halting work, and each acts on a different thing. A session is one run of an agent, with its events and sandbox. A scheduled deployment starts sessions on a schedule. Google Cloud access is absent from the table because revoking it stops neither of the two.

| Control | Effect | What it leaves in place |
| --- | --- | --- |
| `user.interrupt` event, sent by itself | The model response stops immediately | A running tool call can complete first, workflow runs stay open, and earlier actions and messages are not undone |
| Pause a deployment | No new scheduled runs | Manual runs are allowed, and sessions in progress continue |
| Archive a deployment | The schedule ends permanently | Sessions in progress continue |
| Archive a session | New events are blocked | The history is kept |
| Delete a session | The record, events, and sandbox are removed permanently | None of those three |

## Order matters

The two session controls at the bottom work only after the session has stopped, because a running session cannot be archived or deleted. Send the interrupt, then wait for the `idle` status. An open workflow run can keep the session `running` after the interrupt.

An `idle` session resumes on your next message. Archiving is the step that shuts out further events.

## Combining the rows

For a scheduled agent that is working right now, one row is never enough. The deployment controls prevent future scheduled runs, and `user.interrupt` handles the session already under way. Once that session is `idle`, archive it if you still want the history, and delete it when the history is no longer needed.